`claude_project_id` and project tags let the Usage and Cost Analytics API (beta) break down cost and token usage by claude.ai project. Grouping or filtering by either one returns a `400` error unless the caller is a Claude Enterprise organization with access to project tags. Parent organization keys follow separate rules. The rules that govern project tags also hold when a request includes chat and session tags.